**Three things to watch when converting instrument exports to ASM**

Absent fields, inconsistent units and the way dates are written are the three recurring trouble spots in turning a laboratory instrument export into Allotrope Simple Model (ASM) JSON. Each comes with an answer: report completeness when fields are missing, rely on the allotropy library's normalization when unit formats vary, and write dates in ISO 8601. This list of missing fields, unit variations and date formats appears in the ASM schema overview that ships with the instrument-data-to-allotrope skill, in the bio-research plugin of Anthropic's anthropics/knowledge-work-plugins repository.